`claude_chat_viewed` is one of the `claude_*_viewed` activity types in the Activity Feed of Anthropic's Compliance API. These types follow the loading pattern of each app, so their count says little about whether the feed was read fully. Chat messages can exist for a period that has no `claude_chat_viewed` activities, and that alone does not indicate missing data. For completeness, depend on the paginated traversal plus the overlap or reconciliation pass used with window polling, the pattern that queries periods bounded by `created_at.gte` and `created_at.lt`.